You pay for earlier reasoning that the model can use, and you don't pay for reasoning dropped because a new model can't read it. Take a history containing Claude Fable 5.1 thinking blocks. Sent to Claude Fable 5.1 again, the usable blocks remain in context and count as billed input. Sent to Claude Opus 5.5, which can't read them, they are dropped for that request at no charge. This pairing of usability and cost comes from preserved thinking in the Claude API.